**Q: Is there a special beta header just for async tools in Claude Managed Agents, and is the feature limited to the Claude API?**

The required beta header is `managed-agents-2026-04-01`. Async tools, which let the agent keep working and replying while its tool calls run, are a beta feature, so your requests must carry that header.

They aren't limited to the Claude API. Three platforms offer async tools, each with beta status:

- Claude API
- Claude Platform on AWS
- Claude Models on Google Cloud (Anthropic managed)

Support covers select models, and the lists aren't identical across platforms: Claude Platform on AWS doesn't list the Claude Mythos models.